Due diligence workflows draw on deal comparables, financial metrics and industry benchmarks. An AI agent can pull all three automatically through integrations with Daloopa, Morningstar and PitchBook. Those providers form the deal and company data group of pre-built integrations in Anthropic's Financial Analysis Solution, known as FAS, on which financial institutions can build their own agents.